**I'm new to this and need to put a trademark into our register. What information should I have ready?**

Use `/ip-legal:portfolio --add`, Mode 3 of the portfolio skill in the ip-legal plugin from Anthropic's claude-for-legal repository. It adds a single asset interactively and asks for ten items:

1. Type (trademark, patent, copyright, design or domain)
2. Jurisdiction
3. Mark, title or invention name
4. Record owner
5. Key dates, per type: filing, registration, grant, priority, expiration
6. Numbers
7. Classes or claims count
8. Whether the IP management system tracks it under a docket ID
9. Outside counsel or foreign associate, if any
10. Business owner, such as a product line or brand manager